A commercial counsel at a construction firm is tired of review notes that say a clause is weak without saying what to write in its place. Step 3 of the vendor-agreement-review skill in Anthropic's commercial-legal plugin asks for more. Claude is told to take each category in the team's playbook, its stored standard positions, find the matching contract section and compare them.

Every deviation gets the playbook position quoted, the exact quote from the contract, a gap type, a legal-risk rating and a business-friction rating. A "Why it matters" line explains in one or two plain-English sentences what goes wrong for the business if the term stays as it is. A proposed redline gives specific replacement language ready to paste into a markup. "If they won't move" gives the playbook's fallback, or "escalate to [person]" when no fallback exists.